**Decision guide: Enterprise or Advanced controls for AI agents**

Anthropic's guide "Zero Trust for AI agents" says most organizations should aim for its Enterprise tier. Advanced is the baseline when the threat model includes sophisticated adversaries or the regulatory environment leaves little room for error. Three questions show what moving up involves.

**Must the workload be protected from the host itself?** Enterprise isolation is a sandboxed execution environment per agent. Agents run in containers with restricted capabilities, with limited mounted volumes and network access, on runtimes like gVisor that add syscall filtering. Advanced isolation uses hardware and confidential computing: technologies like AMD SEV or Intel TDX, microVM architectures on lightweight hypervisors, and attestation to verify the integrity of the execution environment. The guide says this keeps even the host operating system from inspecting or tampering with agent workloads.

**Is a trustworthy record enough, or is a live view needed?** Enterprise action logging produces immutable audit trails that prevent unauthorized changes. It relies on append-only storage, cryptographic verification of log integrity, and replication against single-point tampering. Advanced logging streams logs in real time to a SIEM (centralized security monitoring), correlates agent activity with other security events and alerts in real time on suspicious patterns. That adds a view of current activity and trends to the record of past events.

**Do decisions need to be replayed?** Replay belongs to Advanced traceability, which keeps full provenance chains from input to output. The complete decision history is recorded, with retrieved context, tool outputs and reasoning steps, so that agent decisions can be replayed for audit and regulatory requirements for algorithmic explainability can be supported.